Every test run in Mei's project prints thousands of lines, and Claude Code reads them all. She only needs the end of the output.

A PreToolUse hook, which runs before a tool call, can rewrite the command. Registered in settings.json for the `Bash` matcher, this script needs `jq`:

```bash
#!/bin/bash
input=$(cat)
cmd=$(echo "$input" | jq -r '.tool_input.command')

# If running tests, keep only the last 100 lines
pattern='^(npm test|pytest|go test)( [^;&|<>`$#\\[:cntrl:]]*)?$'
if [[ "$cmd" =~ $pattern ]]; then
  filtered_cmd="$cmd 2>&1 | tail -n 100"
  echo "$input" | jq --arg filtered "$filtered_cmd" \
    '{hookSpecificOutput: {hookEventName: "PreToolUse", updatedInput: (.tool_input + {command: $filtered})}}'
else
  echo "{}"
fi
```

The script reads its input with `input=$(cat)` and extracts `.tool_input.command`. For `npm test`, `pytest` or `go test`, it returns `updatedInput` with the command piped through `tail -n 100`, so only the last 100 lines reach Claude. For any other command it outputs `{}`.